When Claude reads an Outlook email, a OneDrive or SharePoint file, or a Teams message in Claude Desktop on 3P, that content joins the conversation and is sent to the inference provider the organization uses. In one setup, the content also crosses Anthropic's United States-based infrastructure on its way from Microsoft, through a server where Anthropic neither collects nor stores what passes through. That Anthropic-hosted route is the remote Microsoft 365 connector.